Repeated Argo CD syncs of the MCP tunnel stack in Claude Enterprise can succeed even when the token used at first setup is absent. The reason is that once the setup component has completed a run successfully, its further runs don't call the API. This behavior applies to installs whose certificates are created with a setup token, while installs using your own CA follow different rules.